**What admins can trace about installed artifact apps**

Who installed a Claude artifact as an app (beta), how they answered its permission requests, what the app then did on the computer, and when the Install as app, App permissions, or Full access to the computer settings were changed all go unrecorded in the Compliance API. What does appear is each opening of an app and its access checks, listed in the Compliance API as artifact views.